**Each of our customers defines a custom JSON output format, and we pass it to Claude through structured outputs. Now some calls get a 429. I thought limits only counted traffic?**

Schema variety can cause a 429 as well. Look at the error code: `schema_compilation_rate_limit_exceeded` means your organization has used up its share of the time that the Claude API spends compiling JSON output schemas.

You have two remedies. Retry later, or send fewer different schemas. In your setup, the second could mean letting customers with matching formats share one schema.

Keep this apart from a related failure. A 529 `overloaded_error` can mean that the API can't compile your JSON output schema right now, and the advice for that one is to retry later.